An engineering vice president preparing a budget request needs a published example of what a coding assistant did to a team's output, with numbers. Delight.ai supplied some in its Claude Code case study. Clara Park, a software engineer there, said that since the team adopted Claude Code in November, weekly counts of pull requests (PRs) created and merged have roughly doubled. In early November the team had around 700 PRs created and 600 merged per week. By May it was closer to 1.6K created and 1.3K merged per week. Park added that the rise aligns with the team's growth in Claude Code token usage. The figures are Park's own account and are approximate, so the vice president should quote them as Delight.ai's report about its own team.